To point self-hosted Claude Managed Agents at an SMTP server, choose a hostname or IP address that the SMTP server's certificate matches. Write it bare, as in `smtp.example.com`, and leave the port off, since the port has a separate setting named `mail.port`. The required setting that takes this hostname or address is `mail.host`, and its environment variable is `CMA_MAIL__HOST`.